Scheduling posts ahead of time, publishing them, and running campaigns with creators are tasks that a Claude user can do from Claude with the Hermoso plugin, by the account of its marketplace listing. The posts in question are the user's own. Hermoso is the plugin's name in the Claude plugin marketplace, where these claims appear.